# How Cognition Chooses Its Focus as Coding Gets Easier

Cognition is the company behind Devin, one of the first AI software engineers, which launched in early 2024. In a Q&A with Anthropic, Cognition's CEO, Scott Wu, was asked where the company focuses as AI makes coding itself easier. His answer moved through three steps.

The first step concerns where attention goes. Wu observed that once the act of writing code becomes much easier, people start thinking about all the other parts of the software process and about how to really optimize them.

The second step rejects the idea of one universal tool. "I really don't believe that there's just a single product for all of code or all of software engineering," Wu said. For Cognition, he explained, the question has always been which one thing the company wants to narrow in on and focus on above all else, and how it will turn that thing into "a true best-in-the-world experience."

The third step names the choice. According to Wu, Cognition's answer is largely "the entire flow of how you work with and use a full remote agent." Earlier in the same conversation he had described what working with Devin is meant to feel like: a person operates in terms of higher-level decisions and trade-offs rather than every detail in the code. He gave the example of Devin fixing a bug, sending the pull request (PR), and including a screen recording of itself clicking through to confirm that the fix works.